An analyst who came to a stamping plant from retail is puzzled that so many of his lookups return nothing and that some folders of files seem frozen. The "absent is not zero" guidance in Anthropic's Claude for Manufacturing plugin gives two reasons this bites harder in manufacturing than in most domains. First, a plant has no single database. It has five to eight systems bought at different times by different departments, and the same physical thing carries a different identifier in each. Joins, the matching of records across systems, fail constantly, and a failed join looks like an absence. Second, most of the data arrives as a file on a schedule. Scheduled exports stop running silently and nothing errors. The folder just stops getting newer, while every number downstream keeps being reported as if it were today's.